**Q: I'm pairing the tool search tool with an MCP server. How do I stop every MCP tool description from going to Claude up front?**

Set `"defer_loading": true` in the server's `mcp_toolset`, the object in the `tools` array that configures that server's tools for the MCP connector (beta) in the Messages API. A deferred tool's description is not sent to the model initially. The option is meant for use with the tool search tool, which searches across large tool sets.

Nothing is deferred unless you ask, because the boolean defaults to `false`. To defer the whole server:

```json
{
  "type": "mcp_toolset",
  "mcp_server_name": "example-mcp",
  "default_config": {"defer_loading": true}
}
```

To defer only selected tools, put `"defer_loading": true` under their names in `configs`, the per-tool overrides.